**The top-level `models:` block and unknown Mantle IDs**

The top-level `models:` block in the Claude apps gateway's `gateway.yaml` lets a `mantle` upstream serve a Mantle model ID that the gateway doesn't know. Add an entry whose `upstream_model` maps the upstream's name to that ID, then repeat the entry's `id` in the upstream's own `models` field. The `mantle` provider needs Claude Code v2.1.283 or later on every replica.

```yaml
upstreams:
  - name: mantle-main
    provider: mantle
    region: us-east-1
    models: [my-mantle-model]
    auth: {}
models:
  - id: my-mantle-model
    upstream_model:
      mantle-main: <mantle-model-id>   # placeholder for the Mantle ID
```